**Legacy ZDR shop here. Can the admin accept now and sort out workspaces next sprint?**

That order is backwards for you. With Legacy ZDR, the moment an admin accepts the end-customer zero data retention (ZDR) terms in Anthropic's Verification Portal, access with ZDR turns on for the Claude models those terms cover. It isn't limited to a workspace you picked: it covers every workspace without 30-day retention in the organizations that serve your end customers. If one of those workspaces carries requests from customers who aren't eligible, the access reaches it too. Read the "Separate eligible traffic" guidance first, and have the admin accept afterward.